**Q: In the Zoom Windows Meeting SDK, if I want to mute myself I can just pass 0 as the user ID, right?**

Yes. A user ID of 0 means self in the basic audio example from the Zoom plugin's singleton hierarchy guide (anthropics/knowledge-work-plugins). Audio is a Level 2 feature, meaning its controller sits directly under the meeting service and is fetched after you join a meeting. You get `IMeetingAudioController` from `meetingService`, join VoIP audio, and then mute:

```cpp
// Get controller
IMeetingAudioController* audioCtrl = meetingService->GetMeetingAudioController();

// Use it
audioCtrl->JoinVoip();
audioCtrl->MuteAudio(0, true);  // 0 = self
```

The guide warns that controllers return `nullptr` when you are not in a meeting, so get the audio controller once the join has completed.